**Migration plan: moving Python and TypeScript code off Vertex AI**

Switching from Google Vertex AI to Claude Models on Google Cloud (Anthropic managed) is a change of platform, even though both live on Google Cloud. Vertex AI is run by Google, and its Claude offering, now titled "Claude Models on Google Cloud (Google managed)" within Google Cloud's Agent Platform, brings separate endpoints, a separate request format, a separate feature set and the `AnthropicVertex` client. The destination is the Anthropic-operated Claude API.

**Step 1: replace the client.** The new clients are in beta. In Python, install the `google_cloud` extra:

```bash
pip install -U "anthropic[google_cloud]"
```

```python
from anthropic import AnthropicGoogleCloud

client = AnthropicGoogleCloud()
```

TypeScript has a dedicated package:

```bash
npm install @anthropic-ai/google-cloud-sdk
```

```typescript
import { AnthropicGoogleCloud } from "@anthropic-ai/google-cloud-sdk";

const client = new AnthropicGoogleCloud();
```

**Step 2: check every model string.** The Anthropic-managed platform takes the identifiers that the Claude API takes, such as `claude-sonnet-5-6` or `claude-opus-5-6`. Nothing goes in front of the name, and no `@` separates a date from it. Any string in configuration that carries a prefix or an `@` needs replacing with the Claude API's ID.

**Step 3: review the call sites.** Once built, the client behaves like the standard `Anthropic()` client: messages go through `client.messages.create(...)` and beta session calls sit under `client.beta.sessions.*`.

**Step 4: confirm features.** Matching method names do not guarantee that every feature is offered. Availability on the Anthropic-managed platform is set feature by feature, so each one the application depends on should be verified before cutover.